**My plan is to prove the Cowork rollout worked by reporting hours saved. Is that enough?**

Time saved alone falls short. Success metrics for a Claude Cowork rollout should answer three questions, and the answers should improve week over week. The first is whether people are using it, which means looking at the gap between "has access" and "has delegated a task." The second is how deeply they use it: are users completing work, or just chatting? The third is whether it's paying off, and here you look beyond "time saved" to whether Cowork is being used for work that matters. Report a trend for each question rather than a single figure.